# Decision guide: model, effort, Ultracode, and thinking in the Claude Code VS Code extension

Several controls in the Claude Code VS Code extension change how Claude approaches a task. Most of them sit in the model picker, which opens when you click the current model's name at the bottom of the prompt box or type `/model` there.

| You want | Control | Conditions |
| - | - | - |
| A different model | Model picker | Click the model name or type `/model` |
| A lasting effort level for one model | **Effort**, any level except `max` | The model must support it; the level becomes your default for that model |
| `max` effort | **Effort** set to `max` | The model must support it; the level lasts for this session only |
| A planned multi-agent workflow for every substantive task | **Ultracode** switch | The model must support it; requires dynamic workflows; applies to this session |
| No extended thinking | **Thinking** switch | The model must allow thinking to be turned off |

The lifetimes differ. Choosing `max` and turning on **Ultracode** both affect the current session, while any other effort level carries over as that model's default.

Extended thinking gives Claude more time to reason through complex problems. Its switch is reached through a different route: type `/` in the prompt box and turn **Thinking** off.

If speed or cost is the concern, also check the clock icon in the prompt box. It tracks when the prompt cache expires, and the first response after expiry can be slower and more expensive.